A recruiting tool has Claude browse job boards, and its developer keeps a hard-coded list of action names such as `navigate` and `left_click` to decide which parts of a response go to the browser. Claude Platform offers a simpler test. With the browser toolset class, in beta in the Python and TypeScript SDKs, a loop written without the SDK's tool runner selects the toolset's calls by two checks: the block's type is `tool_use`, and its `toolset_name` matches that of the toolset instance, `browser`.

```python
calls = [
    block
    for block in response.content
    if block.type == "tool_use" and block.toolset_name == browser.toolset_name
]
```

In TypeScript, the block's field stays `toolset_name`, while the instance property is `toolsetName`:

```typescript
const calls = response.content.filter(
  (block): block is Anthropic.Beta.BetaToolUseBlock =>
    block.type === "tool_use" && block.toolset_name === browser.toolsetName
);
```